**Rate limit for tenant usage keys in Claude for Government**

Tenant usage keys, a beta feature of Claude for Government, let a script read usage and estimated cost across a tenant's organizations through the Analytics API. Their rate limit has two parts. A tenant can send at most six requests per minute, and at most two requests at the same time. The per-minute figure is counted across all of the tenant's usage keys, so creating a second key doesn't raise it.